"I've saved your company profile — the other legal plugins will read it and skip these questions." Claude says this to a user whose first claude-for-legal setup has just produced the shared file `~/.claude/plugins/config/claude-for-legal/company-profile.md`. When that file is missing, the company questions come after the orientation and the quick-or-full choice, and the answers are laid out according to `references/company-profile-template.md`, found in the plugin root. The plugin's own questions follow. These steps are set out in the `cold-start-interview` skill of the ip-legal plugin in the anthropics/claude-for-legal repository.